**asset-comps: researching the subject asset**

The asset-comps skill in Anthropic's anthropics/life-sciences repository tells Claude, during its Research phase, to cover the subject asset (the asset being compared with its competitors) at Level 1 depth, the exhaustive tier, for its row in the main table. Claude is to gather efficacy with specific numbers for each reported trial, including population, line of therapy and comparator; safety with incidence rates; and dosing and route (dose, frequency, route of administration), as approved or as used in the latest trial. It also records the asset's stage in the indication and region and the next stated milestone, each with its source.